An investor screening customer-support startups wants to know what one company on her list sells and what it runs on. The Claude Code case study on Delight.ai gives her the basics. Delight.ai is a software startup in North America, and the case study names AWS as its partner. It builds AI agents for customer support on top of Sendbird's messaging, voice, and video infrastructure, which handles 7 billion monthly conversations for enterprise companies. Claude is its primary model. The product, described as an AI concierge, resolves complex, high-stakes interactions in four areas: retail, travel, B2B SaaS, and marketplaces. According to the case study, these are interactions that previously needed escalation to a human.